**Do I need to write code just to show Claude a picture?**

*I'm new here and only want to see what Claude makes of a few screenshots before building anything. Is an API call my only option?*

No. Claude's vision capability, which lets Claude analyze images, is reachable in three ways, and two of them need no code. On claude.ai, upload the image the way you would upload a file, or drag it straight into the chat window. In the Playground, which is part of the Claude Console, add the image to any **User** message block. The third route is an API request, where the picture travels as an `image` content block. For your first look at those screenshots, claude.ai or the Playground will do.